Daniel is writing a small helper program that starts a web server on his laptop and assumes it is safe because only local connections are intended. A case from Anthropic shows why that assumption deserves checking. In its August 6, 2025 announcement of automated security reviews in Claude Code, Anthropic reported that the previous week its team had built a new feature for an internal tool that relied on starting a local HTTP server meant to accept local connections. The security review GitHub action for Claude Code identified a remote code execution vulnerability in it, exploitable through DNS rebinding. Anthropic said the flaw was fixed before the pull request was ever merged. Daniel's design resembles that one, and running the same action on his pull request would put it through the same kind of review.